**The hidden cost of a quoting tool's upgrade**

To improve estimates on tricky parts, a 3D-printing shop raised the effort setting for its quoting agent on `claude-opus-5-5`. Customers used to watch lines such as "Wall thickness looks fine, checking resin stock" scroll past. After the change, the feed has long gaps.

That feed is built from progress updates, the short notes Claude writes between tool calls, returned in beta with `display: "updates"` and the `thinking-display-updates-2026-08-18` header. On supported models, including `claude-opus-5-5`, higher effort means Claude writes these updates less often, so an application that displays them has fewer to show. Long chains of tool calls reduce them too.

The shop can keep the higher effort and add a system prompt instruction that asks for updates. Alternatively, it can follow the example "Reminding a quiet agent to send progress updates". The interface should still handle tool calls that have no update before them.